# How Claude Desktop reaches Salesforce records

Two components let Claude in Claude Desktop work with an organization's Salesforce records: the Salesforce plugin and an MCP server that Salesforce hosts. MCP is the open standard through which Claude connects to outside tools. The plugin comes from a plugin marketplace, and Salesforce's marketplace is among those that Claude Desktop offers preconfigured. An administrator sets up the Claude side in one of two places: the Enterprise Admin Console, on the pages under **Desktop 3P**, or managed configuration delivered through MDM or a bootstrap server.

The work begins inside Salesforce, and two conditions come first. A production org must have usage-based billing, which Salesforce requires before the preparation starts; a sandbox org is exempt. An org on Salesforce Government Cloud calls for an extra check: ask Salesforce whether its hosted MCP servers are available there before doing anything else.

A Salesforce admin then prepares the org in three moves:

1. **Registration.** Claude Desktop is registered as an agent in Salesforce's Headless Toolkit App. The agent type matters: it runs on each user's local machine, not on a provider's server. Its **Redirect URL** is `http://localhost:53280/callback`.
2. **The key.** The registered agent has a **Consumer Key**, which the admin copies. This value later becomes the OAuth **Client ID** in the Salesforce MCP server entry for Claude Desktop. The consumer secret stays unused, since a locally running agent doesn't need it.
3. **Activation.** The admin activates the MCP server called **Salesforce** in the org.

Salesforce's own guides, Set Up Your Org and Activate MCP Servers, cover the registration and the activation.